**Setting a reasoning budget yourself or leaving it to Claude**

Fixing by hand how many tokens Claude may spend on reasoning in the beta Messages API means supplying a number of 1,024 or more that stays below the request's `max_tokens`, a limit that thinking tokens count toward. That number is `budget_tokens`, part of manual extended thinking, selected with `"type": "enabled"` in the `thinking` parameter. To have Claude judge for itself when thinking is needed and how far to take it, use `"type": "adaptive"` instead. Support for each type varies by model.

```json
"thinking": {"type": "enabled", "budget_tokens": 1024}
```

```json
"thinking": {"type": "adaptive"}
```